**How can I spot which tool calls in a Managed Agents session are stuck waiting on me?**

Check the `evaluated_permission` field on the tool-use events. In Claude Managed Agents (beta header `managed-agents-2026-04-01`), a call marked `"evaluated_permission": "ask"` is paused, and it waits until your client answers it. Three event types can carry that value:

- `agent.tool_use`
- `agent.mcp_tool_use`
- `agent.custom_tool_use`

A handler that watches only `agent.tool_use` will miss paused MCP tool calls and paused custom tool calls, so cover all three. When you find one, note its `id` and POST a `user.tool_confirmation` event to `/v1/sessions/$SESSION_ID/events` with that ID as `tool_use_id` and a `result` of `allow` or `deny`.